**The top-level `system` field in the Claude Messages API**

The `system` field is a top-level request field in the Claude Messages API. It carries a system instruction that applies from the first turn of the conversation. The field sits beside `model`, `max_tokens` and `messages`, not inside the `messages` array. Its spelling varies in three SDKs: Ruby calls it `system_`, while C# and Go call it `System`. In Python it looks like this:

```python
message = anthropic.Anthropic().messages.create(
    model="claude-opus-5-6",
    max_tokens=1024,
    system="Reply in plain text with no Markdown.",
    messages=[{"role": "user", "content": "Hello, Claude"}],
)
```